**Turning off Allow sign-in from Claude Code in terminals and IDEs**

**Allow sign-in from Claude Code in terminals and IDEs** can be turned off in the Enterprise Admin Console after developers have signed in. From then on, Claude Code won't start for signed-in developers, and it shows them why. Sessions that are already open are an exception: such a session can keep using the organization's connection and the settings it already has until the developer exits it. Removing the developer's access to the provider or gateway stops that session's model requests sooner.